Giving two groups of Mac users different Claude Desktop settings works in one of two ways. The organization can assign a separate profile to each device group in its MDM, or it can deliver per-user configuration from a bootstrap server. In an MDM rollout, every Mac should carry all of its keys together in a single computer-wide profile, which on macOS is called a machine profile.